A developer building a warehouse inventory assistant on Claude enters a short, generic bucket name in the Claude Console and runs the CloudFormation deploy. The stack fails because the name is already taken. He considers typing a different name into the command and trying again.

The recovery starts further back. He is setting up customer-owned storage for Enterprise Frontier Safeguards (EFS), a beta feature that keeps a workspace's Sealed Safety Data in an Amazon S3 bucket in his own account. The **Connect storage** dialog created a storage destination for the name he entered, and the dialog's command is meant to be run exactly as displayed.

When the bucket name is taken, he does the following:

1. Delete the failed CloudFormation stack in AWS.
2. Delete the storage destination in the Claude Console.
3. Connect a new storage destination under a different bucket name.